**How the 23 tools of the Cloudinary Asset Management MCP Server compare by group**

The Claude marketplace listing for the Cloudinary Asset Management MCP Server names 23 tools. Their range takes in asset upload and editing, listing and search, folders, asset relations, archives and backups, usage details, and transformations. Three groups are useful to set side by side, because each acts on a different thing: a single asset (an image, video, or file), a folder, or a relation between assets.

| Group | Number of tools | Tool names |
|---|---|---|
| Individual assets | 6 | `upload-asset`, `asset-rename`, `asset-update`, `get-asset-details`, `delete-asset`, `delete-derived-assets` |
| Folders | 3 | `create-folder`, `move-folder`, `delete-folder` |
| Asset relations | 2 | `create-asset-relations`, `delete-asset-relations` |

All three groups contain at least one tool whose name begins with "delete". The individual-asset group has two of them, while the folder group and the relations group have one each.

The groups differ in how their names express adding something. Folders and relations both use "create", in `create-folder` and `create-asset-relations`. The individual-asset group uses "upload" instead, in `upload-asset`.

Each group also differs in what it offers beyond adding and removing. The relations group stops at its create and delete pair. The folder group adds `move-folder`. The individual-asset group adds `asset-rename`, `asset-update`, and `get-asset-details`.

These three groups account for 11 of the 23 tools. The remaining 12 are seven listing and search tools and five further tools.